The `bedrock` feature of the `anthropic` crate turns on Amazon Bedrock support in the Anthropic Rust SDK, and it is installed together with `tokio` using the features `macros` and `rt-multi-thread`. No Rust SDK version predates API version `2026-10-21`. To call Claude models numbered 4.6 or lower, which do not support that version on Bedrock, set the client's `anthropic-version` header to `bedrock-2023-05-31`.

```bash
cargo add anthropic --features bedrock
cargo add tokio --features macros,rt-multi-thread
```